**Q: I'm new to this plugin. When the tabular-review skill builds the main grid in Google Sheets, what goes in which rows and columns?**

The main grid is the sheet named `Review`, and the tabular-review skill of the corporate-legal plugin (in Anthropic's claude-for-legal repository) lays it out this way. Row 1 is a work-product header in a merged cell. Row 2 holds the column labels. From row 3 down, each document gets one row. Column A carries the document name or link, and if the documents live in Google Drive, that name is hyperlinked to the file. Columns B onward hold one column per schema column, meaning the columns defined in `.review-schema.yaml`.